**We're a B2B processor. Am I right that a data access request from one of our customer's end users might not be ours to answer?**

Yes, and the dsar-response skill in the privacy-legal plugin of Anthropic's claude-for-legal repository raises exactly this point when locating data. For a B2B processor, the data subject is usually the end user of the processor's customer. The skill therefore says to check whether the Data Subject Access Request (DSAR) is actually the customer's to handle rather than yours. It adds that many processor DPAs say "forward DSARs to the controller," so your agreement with that customer may already direct where the request goes.